Before trusting Claude with a longer onboarding dialogue, Hana, an HR systems developer, wants the smallest Python test in which a second question depends on the first answer. She has three helpers for the Anthropic API: `add_user_message` and `add_assistant_message` append `{"role": "user", "content": text}` or `{"role": "assistant", "content": text}` to a list, and `chat` sends that list through `client.messages.create` and returns the reply text.

A two-turn conversation then reads:

```python
messages = []
add_user_message(messages, "Define quantum computing in one sentence")
answer = chat(messages)
add_assistant_message(messages, answer)
add_user_message(messages, "Write another sentence")
final_answer = chat(messages)
```

The list begins empty. Claude's answer goes into the history before the follow-up does, and the second `chat` call resends all three messages. That resend is what supplies the context, because the Anthropic API retains nothing from the first call.